**Telling vault IDs and credential IDs apart**

*I've got two IDs in my notes, one beginning `vlt_` and one beginning `vcrd_`, and I forget which is which. Where does each one go when I archive a credential with the Claude API?*

Going by the example response of the beta Archive a Credential endpoint, the `vcrd_` one is the credential and the `vlt_` one is the vault. An excerpt of that response:

```json
{
  "id": "vcrd_011CZkZEMt8gZan2iYPQfSkw",
  "type": "vault_credential",
  "vault_id": "vlt_011CZkZDLs7fYzm1hXNPeRjv"
}
```

The object's `type` is `"vault_credential"`, its own `id` starts with `vcrd_`, and the `vault_id` of the vault holding it starts with `vlt_`. In `POST /v1/vaults/{vault_id}/credentials/{credential_id}/archive`, the vault's identifier comes first and the credential's second.